**How the memory limit is counted**

In Claude Managed Agents with async tools (beta), the memory limit for scripts is set on a thread's open scripts as a group. Three things count toward it: each script, the script's data, and the script's open calls. The value can move. While other threads or other sessions use a lot of memory, the server's limit for a thread can be lower than at quieter times.